**Is the case ID enough to know what's already done?**

*My Claude app eval repeats each case several times. On restart I check whether the case ID is in the results file and skip it if so. Sound?*

The case ID alone is too coarse once cases repeat. Resume should be keyed on the pair (case, rep), where rep identifies the repetition, and it should be idempotent on that key.

That gives two guarantees. A restart after a crash skips exactly the rows already written. It also never produces a duplicate-rep row in which the score came from one model call and the transcript from another. Keep harness failures out of `results.jsonl`, because a row at that key makes resume treat the pair as finished and never re-run it.